**Attributing incoming findings to the right worker**

Four subagents research four sources in a Claude Managed Agents (beta) multiagent session, and a client wants to file each result under its author. Whatever an agent sends up to the coordinator, whether a report or a question, is visible on the primary stream with the text in `content` and the origin in `from_agent_name` and `from_session_thread_id`. More generally the event records any message reaching the stream's own thread from a different thread. Its name is `agent.thread_message_received`.